A bug bounty coordinator sees a missing login check reported on several web endpoints and must decide whether to file one ticket or several. The deduplication rules in Anthropic's guide "Using LLMs to secure source code", meant for a model to apply, turn on the fix: a missing global protection, like an auth check, reported per endpoint is a duplicate, while the same missing check on two endpoints is distinct when each requires its own fix.

Also treated as duplicates are the same root cause worded differently, the same vulnerability reported at multiple call sites, and a cause and its consequence flagged in the same path.

Also treated as distinct are different vulnerability classes in the same file, different variables reaching different sinks (the points where input ends up being used), and two independent bugs inside one helper.